`artifact-style.md` in Anthropic's small-business plugin says that the house style for HTML pages must not make the skills' SKILL.md files grow. A skill's delivery step is a single line, with the specific components named alongside it: "Render the result using the house artifact style (`../../shared/artifact-style.md`)". All the CSS and component detail stays in that one shared file instead of being repeated in each skill.